**We store chat history as plain strings. Could I rebuild Claude's turn from the status text that I logged?**

Rebuilding from logged text loses information. With progress updates (beta, Messages API, models such as Claude Opus 5.5), the text that you read is only a summary of what Claude wrote between tool calls. Each update arrives in its own thinking block, and that block is what hands Claude its full note on the next request.

Treat it like any other thinking block and add the entire response to `messages`. In Python:

```python
messages.append({"role": "assistant", "content": response.content})
```

Your logged strings remain fine for the status line or for a transcript. The history that goes back to the API needs the response whole, thinking blocks included.